**Q: I assumed the Claude for M365 traces, logs, and metrics all pass through the same filter before reaching Anthropic. Do they?**

No, there are two approaches. For traces and logs, the add-in uses an allowlist: every field that is not on the list is removed before sending. As a result, they exclude conversation text, document contents, file names, and the names of your connectors and their tools.

Metrics work the other way around. The add-in removes a specific list of fields, which includes file names and connector names, before sending them.

The allowlist covers traces and logs sent to Anthropic. A custom OpenTelemetry collector set in the claude.ai admin console, the manifest, Entra ID claims, or a bootstrap endpoint skips it by design.